Halfway through a chat with Claude about a school fundraiser, a volunteer on the parents' committee asks for a poster. He wonders where the poster will appear and whether he has to leave the conversation to work on it.

He can stay where he is. As of Anthropic's update of September 16, 2026, Claude Design works inside Claude conversations. Anthropic's own illustration of the feature shows a chat asking for a holiday window sign, and the Claude Design file opening on a canvas beside the chat. The volunteer therefore sees the conversation and the design next to each other, and he can edit the poster with Claude or directly. One condition applies: the Design template is in beta on paid plans, on by default for Pro, Max, Ultra, and Team, and off on Enterprise until an Owner turns it on.